**The `bindings` field in the Snowflake SQL API v2**

`bindings` is the part of a `POST /api/v2/statements` request body that supplies values for placeholders in the SQL. The Snowflake reference in the snowflake-api skill of Anthropic's claude-tag-plugins repository describes it as a 1-indexed object with string keys. Every value is a string, and a `type` tells Snowflake how to coerce it. Key `"1"` fills the first `?`, key `"2"` the second, and so on in order. Named placeholders and `:1`-style numeric placeholders are not supported, and bindings cannot be used in multi-statement requests.

```json
"bindings": { "1": {"type": "TEXT", "value": "abc"} }
```